# Design note: running a Claude assistant on Microsoft Foundry

Foundry has two hosting options for Claude deployments, Hosted on Anthropic and Hosted on Azure. Our assistant needs features that fall on different sides of that split, so this note records which deployment serves which traffic.

**Low-latency chat.** We want fast mode on Claude Opus 5.5, which is priced at $8 / $40 and requires no beta flag. Foundry hosts it on Azure only, as a separate deployment named `claude-opus-5-5-fast`. We ruled out Claude Opus 5 for this role, because its fast mode is a research preview on the first-party Claude API ($10 / $50, beta `fast-mode-2026-02-01` in Messages API requests).

**Long tasks with varying effort.** These run on Claude Fable 5.1 and use per-message `effort`, a beta (`mid-conversation-output-config-2026-07-01`) set through a system message's `output_config`. Foundry covers every model that supports the feature. For Claude Opus 5.6 and the Fable and Mythos models, however, it works only on Hosted on Anthropic deployments, so the Fable 5.1 deployment must be of that kind. If we later move to Claude Platform on AWS, the Mythos models have no per-message effort there.

**Thinking display.** Long tasks set `thinking.display: "updates"`, which is in beta on Foundry, the Claude API, Claude Platform on AWS, Amazon Bedrock and Vertex AI. Requests must carry `thinking-display-updates-2026-08-18`, or `"updates"` fails as an unknown `display` value. Supported models are Claude Opus 5.5 and 5.6, Fable 5, 5.1 and 5.2, Mythos 5.1 and 5.2, Sonnet 5.6, and Sonnet 5.5 (with adaptive thinking).

**Fallbacks.** The design omits server-side `fallbacks`, which Foundry, Bedrock and Vertex AI lack. It is a Claude API beta: `server-side-fallback-2026-07-01` covers both `"default"` and the array form, while `server-side-fallback-2026-06-01` covers the array only. On Claude Platform on AWS it is unconfirmed, and the SDK middleware is the route there.